**Most reliable test for "did compaction pause this response?"** *Python SDK, long-running agent loop.*

Inspect the content for a `compaction` block. When `pause_after_compaction` is `True` on the `compact_20260112` edit (Claude Messages API threshold compaction, beta header `compact-2026-01-12`), the stop reason isn't the same for every pause. It is normally `compaction`, but a summary blocked by safeguards comes back as `refusal`. The block is present either way:

```python
paused = any(block.type == "compaction" for block in response.content)
```

Here `response` is the result of `client.beta.messages.create`. A loop keyed only on the `compaction` stop reason would overlook the blocked case. Once `paused` is true, see whether the block's `content` is `None`; if it is, no summary exists and the original messages must be kept.